# Code review: a web fetch tool definition for the Claude Messages API

A teammate proposed this entry for the `tools` array. Web fetch is the server tool that lets Claude retrieve webpages and PDFs.

```json
{
  "type": "web_fetch_20250910",
  "name": "web_fetch",
  "allowed_domains": ["example.com", "docs.example.com"],
  "blocked_domains": ["private.example.com"],
  "use_cache": false,
  "citations": { "enabled": true },
  "max_content_tokens": 100000
}
```

**Blocking: both domain lists are set.** `allowed_domains` names the only domains that may be fetched, and `blocked_domains` names domains that must never be fetched. A definition cannot combine them. This assistant reads two known sites, so keep the allowlist.

**Blocking: `use_cache` is newer than the chosen type.** That parameter requires `web_fetch_20260309` or later. If you plan to add `response_inclusion` afterward, note that it requires `web_fetch_20260318` or later, so moving to that version covers both.

**Missing: `url_sources`.** The pull request description says that links appearing only in results from our own client-side tools should not be fetched. Setting `client_tool_results` to `{"type": "none"}` does that.

**Approved.** `type` and `"name": "web_fetch"` identify the tool. The `citations` object turns on citations for fetched content, and `max_content_tokens` caps content length in tokens. Both are optional, as is `max_uses`, which I added below to limit fetches per turn.

```json
{
  "type": "web_fetch_20260318",
  "name": "web_fetch",
  "max_uses": 10,
  "allowed_domains": ["example.com", "docs.example.com"],
  "url_sources": {
    "client_tool_results": { "type": "none" }
  },
  "use_cache": false,
  "citations": { "enabled": true },
  "max_content_tokens": 100000
}
```